**Validation error after adding a note to my tool output**

*My tool reply had two search results and worked. I added a short text block above them and the Claude Messages API now rejects the request. Why?*

A `tool_result` content array is all or nothing: once one block is a `search_result`, every block must be, or you get a validation error. Move the note into a text block inside one result's `content`, where it also becomes citable. The reply goes in a `"role": "user"` message, and `tool_use_id` must equal the `id` of the assistant's `tool_use` block:

```json
{
  "role": "user",
  "content": [{
    "type": "tool_result",
    "tool_use_id": "toolu_01A09q90qw90lq917835lq9",
    "content": [{
      "type": "search_result",
      "source": "https://docs.company.com/pricing",
      "title": "Pricing Plans",
      "content": [
        { "type": "text", "text": "These plans apply to Acme Dashboard." },
        { "type": "text", "text": "The Starter plan is $10 per user per month." }
      ],
      "citations": { "enabled": true }
    }]
  }]
}
```